A build engineer at a robotics company wrote a shell script that checks his team's add-on catalog for mistakes. One team keeps its catalog in a code repository and another hands over a packed archive, and the script handles neither well.

The Anthropic Rust SDK has two validation methods for plugin marketplaces, both on the beta resource `client.beta().organization().plugin_marketplaces()`. For the archive there is `validate_archive(PluginMarketplaceValidateArchiveParams)`, which sends `POST /v1/organizations/plugin_marketplaces/validate_archive`. For the repository there is `validate_repository(PluginMarketplaceValidateRepositoryParams)`, which sends `POST /v1/organizations/plugin_marketplaces/validate_repository`. Awaiting either one returns a `BetaPluginMarketplaceValidationReport`, so one piece of Rust code can handle both results. Neither path contains a `{marketplace_id}`.

```rust
// params: PluginMarketplaceValidateRepositoryParams
// returns BetaPluginMarketplaceValidationReport
client.beta().organization().plugin_marketplaces().validate_repository(params).await
```